An orchard-management company talks to Claude from a small service that builds its HTTP requests by hand. Its developer now wants Claude to merge the irrigation agent's repeated notes, so she reuses the header the service already sends, `managed-agents-2026-04-01`, on the new request. It does not get her access.

The job she wants is a dream, a research preview feature of Claude Managed Agents on the Claude API that turns a memory store and past sessions into a new, reorganized store. Dream endpoints require their own beta header, `dreaming-2026-04-21`. The `managed-agents-2026-04-01` header on its own doesn't grant access to dreams; it is the header that session calls use.

Her fix is to send `dreaming-2026-04-21` on requests to dream endpoints. Calling through the SDK also works, because the SDK sets the right header on each call.